Could something that never solves the task still earn a good score on your eval of Claude prompts or models? It could if the length of a question, a telltale keyword or the ordering of options hints at the answer. One way to find out is to score a do-nothing system or one that always picks the most frequent class. Should either land far above chance, part of what the eval measures is an annotation artifact.